In Claude Managed Agents, the prebuilt agent harness of Claude Platform, the sandbox takes one of two forms. It can be a Linux container hosted by Anthropic, or it can be a self-hosted sandbox. The Messages API, which is direct access to Claude models, handles this differently: developers who build there bring their own sandbox.